**Q: Resource name or full URL for the Anthropic SDK's Microsoft Foundry client? And is the answer language-dependent?**

Supply one of them, never both: `resource` and `base_url` are mutually exclusive.

- `resource` takes the Foundry resource name, and the SDK builds `https://{resource}.services.ai.azure.com/anthropic/` from it. The matching environment variable is `ANTHROPIC_FOUNDRY_RESOURCE`.
- `base_url` takes the complete address, for example `https://example-resource.services.ai.azure.com/anthropic/`.

Language matters for one environment variable. `ANTHROPIC_FOUNDRY_BASE_URL` works as an alternative to the resource name in every SDK except C#. A C# service configured through its environment should set `ANTHROPIC_FOUNDRY_RESOURCE`.